At 4 a.m. a ski-conditions app runs `claude-sonnet-5` across resort websites, with nobody awake to answer questions. The developer learns that suspicious page text can make Claude stop to verify an instruction and wants to know where that comes from and how to disable it.

It comes from a protection layer on the Claude API's browser use tool. Classifiers automatically scan what the browser returns, such as page text or screenshots, for potential prompt injections (page content posing as instructions). On a match, they steer the model, here `claude-sonnet-5`, to check whether the instruction really came from the developer before acting on it.

That layer isn't ideal for every use case, and one without a human in the loop is an example. Opting out means contacting support at https://support.claude.com/en/. Precautions such as isolation and a domain allowlist remain important whether or not the classifiers are on.